Using the Files API adds 1 GiB to the memory recommended for a self-hosted Claude Managed Agents server under heavy dynamic workflow load, moving it from 8 GiB to 9 GiB per server. The CPU recommendation is unaffected and remains 4 vCPUs. Heavy load here means that workflow runs, which execute agent-written scripts in the background (beta), often approach 128 workflow agents at once with the default `scheduler.max_concurrent_turns`. On Kubernetes the memory figure goes in `limits.memory` under `server.resources` in the server values file.